**Q: How can I see a Zoom API 429 coming and slow down before it happens?**

Read the rate-limit headers after every call. The REST API rate-limits reference in the Zoom plugin (`partner-built/zoom-plugin` in Anthropic's knowledge-work-plugins repository) shows a `callAPIWithMonitoring` function that reads four headers: requests remaining in the current window, the window's maximum, the endpoint category, and the limit type. When fewer than 10% of requests remain, it logs a warning and pauses with `sleep(1000)` before returning the response.

```javascript
async function callAPIWithMonitoring(url, options) {
  const response = await fetch(url, options);
  
  const remaining = parseInt(response.headers.get('X-RateLimit-Remaining'));
  const limit = parseInt(response.headers.get('X-RateLimit-Limit'));
  const category = response.headers.get('X-RateLimit-Category');
  const type = response.headers.get('X-RateLimit-Type');
  
  console.log(`[${category}/${type}] ${remaining}/${limit} remaining`);
  
  // Proactive throttling
  if (remaining < limit * 0.1) {  // Less than 10% remaining
    console.warn('Approaching rate limit - throttling requests');
    await sleep(1000);  // Slow down
  }
  
  return response;
}
```